While reviewing a pull request for a Model Context Protocol (MCP) server, Omar notices this line in a Sampling request and wonders whether it is still acceptable:

```
includeContext: "allServers"
```

Both `"allServers"` and `"thisServer"` are Deprecated values of the Sampling `includeContext` field. They were deprecated in MCP specification revision 2025-11-25. Their earliest removal has no separate date: it follows Sampling itself (SEP-2577), whose earliest removal is the first revision released on or after 2027-07-28.

The migration path gives Omar two fixes to suggest. The author can omit the `includeContext` field entirely, or set it to `"none"`:

```
includeContext: "none"
```

Omar should also mention that Sampling as a whole was deprecated in revision 2026-07-28, with direct integration with LLM provider APIs as its migration path.